**Checklist: taking a vault-based agent from the Claude API to a cloud platform**

A team has prototyped with Claude Managed Agents and vaults (per-user credential stores referenced by ID at session creation) on the Claude API. Its company buys infrastructure through a cloud provider, so the team is checking what carries over.

- [ ] **Confirm the destination.** Besides the Claude API, Managed Agents is available on Claude Platform on AWS and on Claude Models on Google Cloud (Anthropic managed). All three list it as beta, for all models.

- [ ] **Plan for beta status.** The move does not make the feature generally available. Vaults still require the beta header `managed-agents-2026-04-01`. A beta header is how a developer reaches experimental features and new model capabilities that have not yet become part of the standard API.

- [ ] **List the endpoints in use.** The Managed Agents data handling terms apply to `/v1/agents`, `/v1/sessions` and `/v1/environments`. Those endpoints are not eligible for zero data retention (ZDR), with self-hosted Managed Agents under Legacy ZDR as the one exception.

- [ ] **Record the HIPAA position.** Managed Agents is not eligible for HIPAA. That covers all of its sub-features, so vaults are included along with the three endpoints above.

- [ ] **Decide what happens to prototype sessions.** A session is a stateful resource, and its transcript stays stored until someone on the team deletes it. Finishing the prototype does not clear those transcripts, so unwanted ones need an explicit deletion.